The night before delivering a brochure, freelance designer Priya realizes she has lost track of her images. Some came from Canva and others were sent over by the client, and she can no longer say which is which. She wants a record of where each one came from before she hands the work over.

That record is a matter of provenance, meaning the origin of an asset. The Canva Design Skills - Automations.app plugin in the Claude marketplace includes canva-asset-rights-check, a skill that tracks the provenance of Canva assets and of supplied assets. It covers both of Priya's groups of images. Its listing also states when it applies: before a client or commercial handoff, which is the point she has reached. She can install the plugin, made by Automations.app, from its marketplace page with Add to Claude.